**In the Zoom Plugin's Unity architecture, SDK event callbacks go straight to the scene, right?**

No, they return to the Session Manager first. The Zoom Plugin, a partner-built Claude plugin for Zoom integrations, lays out the path in its Video SDK Unity reference. The Session Manager Script, the central script of that architecture, calls the Zoom Video SDK Unity Wrapper. The wrapper emits SDK event callbacks, those callbacks flow back to the Session Manager, and the Session Manager then updates the Unity scene and UI. These lines of the reference's flowchart trace the loop, with `Scene` standing for the Unity scene and UI:

```text
SessionMgr --> Wrapper[Zoom Video SDK Unity Wrapper]
Wrapper --> Events[SDK Event Callbacks]
Events --> SessionMgr
SessionMgr --> Scene
```